**Q: Surely it's more efficient to spec out a login form completely up front, validation and password rules included, than to go back and forth with the agent?**

Anthropic's guidance points the other way. Its article "How to scale agentic coding across your engineering organization" advises starting simple and refining iteratively, and it happens to use a login form as the illustration. The first prompt is "Create a basic user login form." The second is "add input validation," and the third is "implement password strength requirements." Anthropic says this progression tends to work better than specifying everything at once. The wording is "tends to," so it describes a general pattern with agentic coding tools such as Claude Code and is not a guarantee for every task.